**Enterprise Analytics API and Claude Code Analytics API**

The Enterprise Analytics API and the Claude Code Analytics API both provide programmatic reporting for Claude Code, which means per-user usage and cost data delivered over an API. They differ in which organizations they serve. The Enterprise Analytics API is the one for Claude Enterprise organizations, and the Claude Code Analytics API is the one for organizations that deploy through Claude Console.